**Q: Uh oh. `claude update` told me "Release verification failed for Claude Code". Did it leave me with a half-installed, broken copy?**

No. The message comes from `claude update` or `claude install` and takes this form:

```text
Release verification failed for Claude Code <version> (<reason>). The update was not installed.
```

Claude Code was unable to confirm that the release it was preparing to install is genuine, and for that reason it installed nothing at all. Whatever version was on your machine beforehand continues to work. Note the reason shown in parentheses, since it determines your next step: a value beginning with `sidecar_fetch_` means rerun the same command from your shell, while any other value means try again later.